**Narrowing down the edit that cost you thinking blocks**

Only part of a request needs examining when thinking was invalidated: `system`, `tools`, and the messages up to the earliest reported block. Set these beside the version that existed when Claude wrote that block, and give `system` and `tools` priority if all blocks were flagged. Lacking logs, repeat the request with `prefix_mismatch_behavior: "error"`, and the Claude API's 400 error may say what differs. The earliest block's location is the `path` of the first `prefix_binding_mismatch` entry in `input_transformations`, returned under the `thinking-binding-controls-2026-08-01` beta header.